An IT support specialist is helping a colleague whose screen reader skips part of a Claude Code prompt. Her draft bug report says only, "Doesn't read properly with a screen reader." She wants to know what to add before she submits it.

A report about a screen reader, magnifier, or terminal problem goes to the Claude Code issue tracker at https://github.com/anthropics/claude-code/issues, and it should include three details:

- the operating system
- the terminal application
- the assistive technology's name and version

If her colleague runs NVDA in Windows Terminal on Windows, the report states Windows as the operating system, Windows Terminal as the terminal application, and NVDA with its installed version number. The assistive technology also belongs in the issue's title, so she rewrites the title to mention NVDA before filing.